**The Claude Code GitHub Action's write-access check on public repositories**

The Claude Code GitHub Action (`anthropics/claude-code-action`) checks whether a commenter has write access and rejects unauthorized users. In a workflow for Amazon Bedrock, Google Cloud's Agent Platform or Microsoft Foundry, the credential steps run before that check. On a public repository, where any user's comment with the trigger phrase `@claude` starts the workflow, the rejection comes only after a GitHub App token has been generated and the cloud sign-in has happened. Those runs leave audit-log entries and consume Actions minutes. Adding a step that verifies the commenter's write access before the credential steps avoids them.